**Q: For everyday work, when does Anthropic's privacy-legal plugin expect something to be kicked upstairs rather than handled by the usual person?**

The escalation table in the plugin's practice profile template gives conditions for three issue types:

- **Routine DSARs (data subject access requests):** these stay with the handler and go to the user on unusual scope, a litigation hold or a potential dispute.
- **Customer DPA (data processing agreement) negotiations:** the user handles them, and they go to the GC (general counsel) when terms fall outside the fallbacks in the DPA playbook.
- **PIAs (privacy impact assessments) for high-risk processing:** these go to the GC or the DPO (data protection officer) for biometric data, children or automated decisions.

Regulator contact and suspected breaches are treated differently and are always escalated immediately.